**Enforcing Auto mode deny rules in the terminal**

An administrator who fills in **Auto mode rules** on the Enterprise Admin Console's **Capabilities** page affects tasks and Code sessions in Claude Desktop only. Claude Code in the terminal and in VS Code isn't covered by that field. Adding the deny rules to the console's JSON doesn't work either, as Claude Code ignores `autoMode` there. It likewise ignores `allowManagedPermissionRulesOnly` and `sandbox.filesystem.allowManagedReadPathsOnly` in that JSON. For all three, the organization must keep managed settings on developers' computers beside the console.